At a youth literacy charity, Tomasz runs operations, which means contracts, office logistics and, this month, recruiting. The fundraising team has an empty desk, and he would like a worked example with someone in a job like his, since generic hiring advice has not matched his day.

The Claude Academy tutorial "Hire and onboard a new team member with Claude" is built on that scenario. Its main character is an operations manager with an open seat for a development associate, and she uses Claude Cowork to hire and onboard that person. Claude prepares the job post, interview guide and screening rubric for the seat. After the manager makes the hire, Claude plans the associate's first 90 days. Tomasz can follow the tutorial as a close match for his own vacancy and bring his fundraising role to Claude Cowork.